Notion shows up twice in the `agent.md` frontmatter of the Field monitor template for Claude Managed Agents: once where the MCP server is declared with `name: notion` under `mcp_servers`, and again where a toolset refers to it by that same name. The reference is the `mcp_server_name` field of an `mcp_toolset` entry, which sits next to `agent_toolset_20260401` as one of two items in `tools`.

```yaml
tools:
  - type: agent_toolset_20260401
  - type: mcp_toolset
    mcp_server_name: notion
```